**Claude Code greps around and opens lots of files just to find one function. Can I make that leaner?**

*It's a big, unfamiliar codebase in a typed language, and the searching seems to chew through tokens.*

Install a code intelligence plugin. For typed languages, these Claude Code plugins give Claude precise symbol navigation in place of text-based search, which cuts unnecessary file reads while it explores unfamiliar code. One "go to definition" call can stand in for a grep followed by reading several candidate files.

There is a second benefit. The language servers you have installed report type errors automatically after edits, so Claude catches its mistakes without having to run a compiler.